**Member-made plugins in Claude for Government**

Uploading a plugin file, or asking Claude to create a plugin, is not open to Claude for Government members by default. Leaving it closed does not remove anything: plugins a member already uploaded or created remain installed. It does narrow **Plugin sources** in Claude Code, where under **Any source** members cannot add their own marketplace from a file or folder on their machine. The switch that governs this, in Claude Code and Claude Desktop 1.37937.0 or later, is **Let members add their own plugins** on the admin portal's **Config** page.